**The lowest-scoring cases in our Claude eval are also the ones my teammates have to read three times to understand. Are those our hardest cases?**

They may only be the most obscurely worded. When a case looks hard because of its phrasing, the score measures prompt-deciphering: how well the model decodes the request, and not how well it solves the underlying problem.

Difficulty in an eval case should come from the problem. Rewrite those prompts to state the task plainly, then rerun them. A case that stays hard after a plain rewrite gets its difficulty from the problem and is worth keeping. If you need tougher cases, choose problems that are hard in themselves and keep the wording clear.